**404 on a service account I created two seconds ago**

*My Python provisioning script creates a service account with the Admin API, immediately grants it a workspace role, and sometimes gets `NotFoundError`. Did the create fail?*

Probably not. The Admin API's service account endpoints can lag behind creation: an object made a few seconds ago can briefly return 404 or be missing from a list. Retry on 404 when a call references something you just created:

```python
import time
import anthropic

def retry_on_not_found(call, attempts: int = 6, delay: float = 5.0):
    for attempt in range(attempts):
        try:
            return call()
        except anthropic.NotFoundError:
            if attempt == attempts - 1:
                raise
            time.sleep(delay)

grant = retry_on_not_found(
    lambda: client.beta.organization.service_accounts.workspaces.add(
        service_account.id, workspace_id=workspace.id, workspace_role="workspace_developer"
    )
)
```

The helper re-raises on the last attempt. These beta endpoints accept only the `org:admin` OAuth credential.